**One extra check before trusting schema-bound batch output**

*I'm reviewing a colleague's pull request. It runs structured outputs through Claude's Message Batches API and parses anything marked `succeeded` without looking at anything else. Should I approve it?*

Ask for one change first: the code should inspect the stop reason before using each result. The type `succeeded` tells you that the request was successful and that the result includes the message. It doesn't settle whether the content fits the schema you supplied, because with structured outputs a result might, in rare cases, fail to match it.

On models later than Claude 5.5, a stop reason can tell you when that has happened. The value is in the `stop_reason` field of the `message` inside the succeeded result.